**Is there a decorator or handler registry so that Claude Managed Agents calls my Python function automatically, the way `@tool` did?**

Automatic dispatch is a Claude Agent SDK behavior. With Claude Managed Agents (beta), the client does that job. When the agent wants a custom tool, the session emits `agent.custom_tool_use`. You call the function with the event's `input` and send the output back:

```python
def get_weather(city: str) -> str:
    return f"{city}: 18°C, clear"

# inside the session's event stream loop
if event.type == "agent.custom_tool_use":
    result = get_weather(**event.input)
    client.beta.sessions.events.send(
        session.id,
        events=[
            {
                "type": "user.custom_tool_result",
                "custom_tool_use_id": event.id,
                "content": [{"type": "text", "text": result}],
            }
        ],
    )
```

`custom_tool_use_id` holds the `id` of the event you're answering. Repeat this for every `agent.custom_tool_use` event on the stream.